**Finding a spoken conversation with Claude afterward**

To reread something discussed aloud with Claude, a user can look in chat history, the same place where typed conversations are stored. The spoken exchange appears there in written form, as a text transcript of the audio. An idea talked through on a commute, for example, can be read back later. Saving these transcripts is how Claude voice mode, a beta feature on every plan, handles its conversations.